**How to get untagged answers from Claude Tag in a support or policy channel**

Claude Tag, which adds Claude to a team channel, can answer questions without waiting for an @-mention. These steps suit a support or feedback channel, where Claude answers immediately from the channel's knowledge base, and a reference or policy channel, where a question like "what's the onboarding process?" is answered from the policy doc.

1. **Check that automatic replies are on for the channel.** Claude reads the channel continuously. With automatic replies on, it weighs every message and decides whether it can answer the question or pick up the work described.

2. **Write one line about what deserves a reply.** Name the messages Claude should answer without a direct tag and the ones it should stay out of.

3. **Send the line in the channel**, for example:

   ```
   @Claude remember for this channel: when someone posts an account name or asks about an open item, reply even if nobody tagged you. Stay out of scheduling and social chatter.
   ```

   Claude stores the line in the channel's notes and takes it into account when deciding whether to reply.

4. **Test it.** Post one untagged message that the line covers and one that it excludes, then see which of them Claude answers.

5. **Quiet a single thread when needed.** If one conversation should continue without Claude's untagged replies, type `!mute` in that thread, or send this message there:

   ```
   @Claude only respond when I @-mention you.
   ```

   Either one affects only that thread, and `!unmute` reverses `!mute`.